Mei, a backend developer, wants her Claude agent to add an "/items" route to her Python web service. She worries that the agent will paste in new code that clashes with what she has already written in main.py.

Reading before writing addresses that worry. The pattern means Claude inspects a file's current contents before changing it. In a worked example of this same request, Claude first reads the 31 lines of main.py to understand how the existing code is structured. Only after that does it update the file, with 5 additions that define a `get_items` function for the new route. The order matters because knowing the current structure is what lets Claude make the requested change safely, without breaking existing functionality. Mei should build her agent so that the read step always comes before the edit.